In a Messages API request to Claude Opus 5.6, `max_tokens` is a limit that thinking counts toward, so a small value can cut off a long turn. The Java and PHP SDKs call it `maxTokens`, and the C# and Go SDKs call it `MaxTokens`. Recommended starting points are 128,000 for agentic coding or 64,000 for other work at `xhigh` or `max` effort. Stream the response when using limits of that size.